**Do archived workspaces drop out of a telemetry destination's workspace listing?**

*I assumed that once a workspace is archived it stops showing up, so my script treats every workspace ID from the listing as active. Is that safe?*

No, that assumption is wrong. The list returned by the Claude API's List Telemetry Destination Workspaces endpoint (`GET /v1/organizations/telemetry_destinations/{destination_id}/workspaces`, a beta organization endpoint) includes archived workspaces. A `workspace_id` appearing in the response's `data` array tells you that the workspace is on the telemetry destination's workspace list. It does not tell you that the workspace is unarchived, so your script shouldn't treat presence in this listing as proof that a workspace is active.